**New to this. I decoded my SPIRE token and see a bunch of fields. Which ones should I check for Anthropic?**

Your token is a JWT-SVID, a signed JWT identifying a SPIFFE workload. For Workload Identity Federation with the Claude API, inspect three claims:

- `iss` should equal the OIDC Discovery Provider URL you registered with Anthropic as the federation issuer, such as `https://oidc-discovery.prod.example.com`.
- `sub` should be the workload's SPIFFE ID, such as `spiffe://prod.example.com/ns/inference/sa/worker`.
- `aud` should include `https://api.anthropic.com`.

In SPIRE, the `iss` value comes from the server's `jwt_issuer` setting, while `aud` is whatever the caller supplied when fetching the token. Once all three look right, try a real exchange through an Anthropic SDK.